**One feed for all US federal agencies**

To get a federal document's type, title, abstract, effective date and citation as structured data, along with the comment deadline when the document is a proposed rule (NPRM), the regulatory-legal plugin in Anthropic's claude-for-legal repository relies on a single endpoint. Its `reg-feed-watcher` skill says this endpoint covers every US federal agency and accepts queries by document type, by date range (since the last check) and by agency slug. The endpoint is `https://www.federalregister.gov/api/v1/documents`, the Federal Register API.